**Q: I noticed something called a "limit reset" in my Claude account. What is it, and does everyone get one?**

A limit reset is an offer that Claude gives occasionally to eligible plans, so it isn't something every account has at all times. When you use one, it restores usage, and what it restores depends on the type of reset shown to you. There are three types. A five-hour reset refills the five-hour session limit. A weekly reset refills the weekly usage limit. A Fable limit reset gives back the weekly usage you spent on Fable models and, if your account has a five-hour limit, refills that limit fully. Check which type you have before using it, because using a reset can't be undone.